Context editing, the Claude Platform beta feature that clears selected tool results and thinking blocks from conversation history, is not HIPAA eligible. This holds for its applicable endpoint, `/v1/messages` with `context_management`. The feature is eligible for zero data retention, subject to restrictions for Covered Models, but that status is separate from its HIPAA status.